**Timeline of a growth-pulse run**

The growth-pulse skill in Anthropic's Small Business plugin reports on whether an owner's sales and marketing are working. Its instructions to Claude fall into this order.

**Invocation.** Claude is to start pulling data without asking permission, since the owner has already invoked the skill.

**Writing.** The tone has to match the numbers. The skill forbids manufactured urgency: when growth is steady, the pulse should read as steady.

**Delivery.** The owner gets the pulse in chat and also gets the full pulse as a separate deliverable, which adds to the chat version and never replaces it. To choose the format, Claude checks `Output preference` in the `## Business context` block, following the shared rule in `../../shared/artifact-style.md`, and does not default to a markdown file.

**The save offer.** Once the pulse has been presented, Claude offers a single time to save it as a file or post it to Slack. A Slack post is an outward write, so it happens only on an explicit yes, and the offer itself serves as the approval gate. If the owner says no or does not respond, Claude moves on and does not ask twice.

**The close.** The run ends with what the pulse found in one line, followed by the single most relevant next step and at most two others. When the actions point at content or promotion, "what should I promote" runs `content-strategy`. When the funnel is the problem, "fill my funnel" runs `/grow-pipeline`. For the finance-side twin of the skill, "how's the business doing" runs `business-pulse`. Three offers is the maximum, and an offer that the owner declined during the session is never repeated.